**Reaching server functionality without managing the connection**

When application code needs something that a Model Context Protocol (MCP) server provides, for example the list of its tools or the result of running one, it does not have to deal with the low-level details of the connection itself. A separate component carries the communication with the server and makes the server's functionality available to the rest of the program. That component, the bridge linking application code to the server, is the MCP client.